Prompt caching stores the opening portion of a prompt, called its prefix, so that requests beginning the same way can reuse it. In Claude's Message Batches API, caching a prefix shared across the requests of a batch can lower both cost and latency. Hits are provided on a best-effort basis only, since batch requests are asynchronous and can be processed concurrently and in any order.